**Freeing context while keeping the same Claude Code conversation**

A long Claude Code conversation can fill the context window while the task is still unfinished. Running `/clear` would open a new conversation with empty context, which is the wrong result when the work has to carry on. Summarizing what has been said frees space and lets the conversation continue, and `/compact` is the command that does it. To steer what the summary concentrates on, add focus instructions after the command name.